# Worked example: a stock comparison with dynamic filtering in Python

Suppose an application asks Claude to fetch the current prices of two stocks and compare their P/E ratios. Current prices are changing data, one of the categories that lead Claude to search, and the prompt also asks for a search outright. The request below uses the Anthropic Python SDK, the Messages API and `claude-opus-5-6`.

```python
client = anthropic.Anthropic()

response = client.messages.create(
    model="claude-opus-5-6",
    max_tokens=4096,
    messages=[
        {
            "role": "user",
            "content": "Search for the current prices of AAPL and GOOGL, then calculate which has a better P/E ratio.",
        }
    ],
    tools=[{"type": "web_search_20260318", "name": "web_search"}],
)
print(response)
```

The tool entry holds just a `type` and a `name`, and that is enough for dynamic filtering, the feature in which Claude writes and runs code to trim search results before they reach its context window.

Defaults explain why so little is needed. The `allowed_callers` field determines whether Claude calls web search directly or from code execution. On `web_search_20260209` and later versions, including the `web_search_20260318` used here, it defaults to `["code_execution_20260120"]`. When filtering runs, the API provisions the code execution it needs, so `tools` does not have to list the code execution tool. Those code execution calls carry no additional charge beyond standard token costs.

This single call may involve several searches. Claude chooses when to search, the API runs the searches and returns the results to Claude, and the cycle can repeat before the turn ends. The final response cites the sources used.